Can a customer support chatbot built on Claude afford a more advanced model whose base latency is higher, meaning that processing takes longer? Sometimes it can. If the answer is displayed progressively while it is generated, the longer processing time has a softer impact on the person waiting. The technique that provides this progressive display, and that in some cases opens the way to such models, is streaming.